# Briefing: Known Pitfalls in the Zoom Layers API

The Layers API is the part of the Zoom Apps SDK that draws participants, images and a webview into immersive layouts and camera overlays. The partner-built Zoom plugin in Anthropic's knowledge-work-plugins repository includes a Layers API reference that flags the following points.

**The `webviewId` parameter.** Zoom's official guides show `webviewId` in examples for `drawWebView` and `clearWebView`. The TypeDoc definitions at v0.16.36 leave it out, and they list no parameters at all for `clearWebView()`. The plugin's reference reasons that an app has only one webview, so the parameter may be vestigial, and it advises omitting it if in doubt.

**High-density screens.** `drawImage()` has no direct support for HiDPI image sizes. On HiDPI or Retina displays, the reference's guidance is to render the canvas with `window.devicePixelRatio` as the scaling ratio, remove that ratio from the x/y values sent to `drawImage`, and retain it for width and height. Full-screen images may have to be tiled.

**Two instances of one app.** The sidebar panel is a separate instance from the camera or immersive app. Messages pass between them when one side calls `zoomSdk.postMessage()` and the other registers `zoomSdk.addEventListener('onMessage', ...)`. This app-to-app messaging does not require `connect()`.

**A deprecated identifier.** Removing a participant's video takes `participantUUID`. The older `participantId` is deprecated.

```javascript
await zoomSdk.clearParticipant({ participantUUID: 'uuid' });
```